Estimators at a roofing contractor notice that their bid assistant never applies the regional pricing rules. The developer, who works on a Windows laptop, finds the pointer in the instructions written as `reference\guide.md`.

The assistant uses an Agent Skill, a directory of instructions and supporting files, and Claude moves through that directory as it would through a filesystem. File paths therefore matter. They should use forward slashes, as in `reference/guide.md`, even when the Skill is authored on Windows. Unix-style paths work across all platforms, while backslash paths cause errors on Unix systems.

After correcting the slashes, the developer should test file access patterns. That means sending real requests, such as a bid that depends on the pricing rules, and verifying that Claude can navigate the directory structure and reach the right file.